**Planning a bulk job to set overrides for a few hundred Claude Enterprise members. How fast can it run?**

Budget for 60 requests per minute in total. The Spend Limits API applies one rate limit per organization, and all eight endpoints draw from it: the four for spend limits and the four for spend limit increase requests. Anything beyond the limit gets **429 Too Many Requests**.

Since the allowance is shared, reads count alongside writes. If a dashboard polls `GET /v1/organizations/spend_limits/effective` ten times a minute, your bulk job's calls to `POST /v1/organizations/spend_limits` have 50 left in that minute. With nothing else running, 300 overrides need about five minutes, so pace the job accordingly.